On the first morning of a pilot at a regional library system, a cataloguer opens Claude Desktop on third-party (3P) and finds nothing to choose in the list of models. Dario, the administrator who connected the app to the library's LLM gateway, has two places to look when the model picker is empty or missing models.

The first is the gateway's response to `GET /v1/models`. The second is the `inferenceModels` list in his Claude Desktop configuration. The two are linked by a fallback: when `/v1/models` is unreachable or returns an error, the picker uses the `inferenceModels` list instead. If that list is empty, so is the picker. Dario finds that the endpoint returns an error and that he never filled in `inferenceModels`, which together explain the blank picker the cataloguer saw.